**Case study: a role audit across two cloud-based Claude products**

Mei, an access administrator, was asked whether her company had the right people in place to set up customer-managed encryption keys (CMEK). With CMEK, the customer supplies a key from its own cloud key service and Anthropic encrypts certain data at rest with it. Two divisions were interested, and each used a different product.

The logistics division described its product only as "Claude through Amazon." Mei opened its Claude Console and saw **Account managed by AWS** in the sidebar. That label identifies Claude Platform on AWS. She recorded three consequences. The key would be an AWS KMS key. The person doing the setup needed the Admin role. The instructions to follow were on the dedicated Claude Platform on AWS page, because the general AWS KMS page serves Claude Platform and Claude Enterprise.

The analytics division ran Claude Models on Google Cloud (Anthropic managed). Its key would be held in Google Cloud KMS. The required role had a similar name, Claude Admin, but it was a distinct entry in her notes, identified as `roles/claude.admin`. Nobody in the division held it yet, so she filed a request.

Her summary read:

| Product | Key service | Setup role |
|---|---|---|
| Claude Platform on AWS | AWS KMS | Admin |
| Claude Models on Google Cloud (Anthropic managed) | Google Cloud KMS | Claude Admin (`roles/claude.admin`) |

Mei added one more line beneath the table. Holding a role doesn't turn the feature on. CMEK is optional, and an eligible organization has it enabled by contacting its Anthropic account team, so that conversation became the next task.